**Withdrew my phase-one tools with `tool_removal`, wait tool included. Now a 400. Which removal broke it?**

The conversation still has an earlier result marked `status: "running"`.

**Answer:** Removing the wait tool did. On the Claude Messages API, any request with a running result or a late result (a further `tool_result` sent afterward for an async call) needs the wait tool to be available after the last message, or it returns a 400 error.

Withdrawing your custom tools is fine: a call still accepts late results after a `tool_removal` block withdraws its tool. The other direction works too, since a custom tool defined by a `tool_addition` block can have async calls. Keep the wait tool available and change the others as needed.